Could a developer adjust nucleus sampling in a Messages API request that also had extended thinking switched on? From May 22, 2025 the Claude API allowed it, within limits. The permitted values ran from a low of 0.95 up to 1, a range stated specifically for requests with extended thinking enabled. The sampling parameter covered by this allowance was `top_p`.